A dashboard or deck that presents a user's numbers can be built from data the user already has. The input may be a report or a spreadsheet, or it may be a live connection to data platforms or to a CRM, with Salesforce as Anthropic's example. The Claude feature that turns these inputs into the dashboard or deck is Claude Artifacts.